**Hi! New to agents. Mine can hand work to helper agents, but on Claude Opus 4.8 it mostly does everything solo. Did I wire it up wrong?**

Not necessarily. Those helpers are called subagents, and Claude Opus 4.8 tends to spawn fewer of them by default. The behavior is steerable: give the model explicit guidance in the prompt about when subagents are desirable. Here is a toy example for a coding use case:

```text
Do not spawn a subagent for work you can complete directly in a single response (e.g. refactoring a function you can already see).

Spawn multiple subagents in the same turn when fanning out across items or reading multiple files.
```

The first line keeps small jobs with the main agent, and the second says when several subagents should start in one turn.